# Design note: the design-elevation Skill for Claude

The design-elevation Skill, a Claude Academy example, makes Claude treat visual requests as a design director would. A Skill is a packaged set of instructions and reference files.

## Intended behavior

Claude begins with a functional version and then elevates it. It questions every choice of typography, color, layout and spacing, and draws on professional references: Stripe, Linear, Apple, Bauhaus and Swiss design. The user sees only the polished result unless they specifically ask to see the design thinking.

## Files

`design-elevation/SKILL.md` defines when and how the Skill activates. Five reference files support it:

| File | Role |
|---|---|
| `DESIGN_INTERROGATION.md` | Five levels of questions to run before delivering |
| `TECHNIQUE_CATALOG.md` | 400+ visual techniques organized by what they achieve |
| `REFERENCE_LIBRARY.md` | Curated design exemplars |
| `ELEVATION_PROTOCOL.md` | An 8-phase refinement process |
| `DESIGN_PHILOSOPHY.md` | Principles for balancing expertise with restraint |

## Why iteration is built in

Refinement happens as a process within the Skill and replaces several rounds of prompting by the user. The quality-standard questions force Claude to measure its work against benchmarks, so that it turns down generic defaults in favor of more creative and unique decisions.

## Why the catalog can be large

Skills load by progressive disclosure, bringing in reference files only when needed. The 400+ techniques stay out of Claude's context until Claude must pick techniques for a specific weakness, and it then applies 1-2 of them strongly. The same mechanism lets a user have many Skills available without overwhelming the context.